**Why store a record per event when verifying the Access Transparency log? Isn't the checkpoint enough?**

The records let you re-check. With the transparency log (in beta, read through the Compliance API), an event you read again must be served with the same log index and the same leaf bytes as when you verified it. No event may lose its index, and while you are enrolled, none may newly appear without one. Events that had no index on your first run are your pre-log history.

Coverage has a limit: a run that re-reads only recent Activity Feed events re-checks only those. To re-check older events, verify the copies you kept again.